**Q: What do `cmek_operation_unsupported` and `cmek_not_ruled_out` mean when I try to create a Claude Tag Bundle?**

Both concern customer-managed encryption keys (CMEK), and both arrive with HTTP status 400 from the beta Create Bundle endpoint, `POST /v1/organizations/claude_tag/bundles`. They differ in certainty. `cmek_operation_unsupported` means the organization uses customer-managed encryption keys, and the request is not supported for it. `cmek_not_ruled_out` means the organization may use such keys, and the request is unsupported in that case too. So confirmed use isn't needed to block the call, since possible use is enough. Each code appears in `error.details.error_code`, and each describes the organization, not a mistake in your request body.